**`defaultEnabled: false` for Claude Code plugins**

`defaultEnabled: false` is a declaration that Claude Code plugins could make starting in version 2.1.154 (May 28, 2026), either in `plugin.json` or in a marketplace entry. Users turned such a plugin on with `/plugin` or `claude plugin enable`. One exception held: dependencies of enabled plugins were still enabled automatically.

```json
{
  "defaultEnabled": false
}
```